`/ship` in Claude Code takes a change through four steps:

1. **Pull request**: the command can commit your work, push your branch, and open the pull request as you.
2. **Review**: Claude reviews the change with `/code-review`.
3. **Watch**: Claude keeps checking the pull request from your session and pushes fixes.
4. **Merge**: once the pull request is ready, you merge it yourself.

Only the first three steps are handled for you.